After running forty test questions through a warehouse inventory assistant, a developer computes the slowest-1-in-100 time for two Claude API setups and sees one come out well ahead. She is about to report that the worst-case wait has improved.

The figure she computed is p99 latency, the wait for the slowest 1 in 100 requests, and it needs many tasks to measure reliably. A p99 drawn from only a few dozen tasks is just a hint. She can keep p99 as the metric that matters for the assistant, but her report should say plainly that forty tasks can't establish the improvement. To claim more, she needs a much larger set of tasks, with the current setup and the change timed in the same run from the same client.